Finishing a task, as opposed to only explaining how to do it, is the reason Claude draws on Claude Cowork's capabilities during a chat. With permission to read, edit and create the files a person selects, Claude can do the work itself when the request calls for it. Anthropic calls this arrangement, in which all conversations begin as chats, the unified experience. Its rollout across plans is in progress, so an account or organization that has not received it yet will find Cowork beside Chat.